Needing a beta feature changes two things about how Go code talks to Claude's Message Batches API, which processes Messages API requests asynchronously. The types all gain a `Beta` prefix, so `MessageBatchResultsParams` becomes `BetaMessageBatchResultsParams`, and the rest follow suit. The calls also move off `client.Messages.Batches`. In the Claude Go SDK, the service that takes over for such a batch is `client.Beta.Messages.Batches`.

```go
stream := client.Beta.Messages.Batches.ResultsStreaming(ctx, batchID, anthropic.BetaMessageBatchResultsParams{})
defer stream.Close()
```